After taking over operations at a digital agency, Hannah inherits a SearchAtlas login that several colleagues have used. She has no clear idea what is set up in it or where the quotas stand.

With the SearchAtlas Toolkit plugin from the Claude marketplace, she can run:

```
/my-account
```

The `/my-account` command gives an account overview. It lists all OTTO projects, brand vaults, GBP (Google Business Profile) locations, PPC (pay-per-click) campaigns, content artifacts and AI visibility projects across the user's SearchAtlas account, and it adds a quota summary. Its scope is the whole account, which suits Hannah's inventory. If she later wants depth on one client, the plugin's `/business-report` command is the single-business deep dive.